**Tool calls left by a dropped stream**

The SDK thread helper for Claude API message threads (beta) keeps the part of a response that arrived before a stream dropped. If that part ends in tool calls, your next message should answer them. The exception is a request with a strict tool or a JSON output format. In that case, don't run the calls and don't continue the thread. Start a new thread with a create request that excludes the response and ends with your own last message. If the helper's params end with that `assistant` message, remove it from `messages` first.